Soon after uploading a new release of her law office's add-on, Beatriz sends a follow-up request and receives HTTP 409. She is unsure whether something is wrong with her files or whether she simply acted too early.

The `error_code` settles it. In the Claude API's Plugins resource, `scan_pending` means that the content scan of a version is still running. The details, of type `ScanPendingErrorDetails`, name that version:

```
error_code: "scan_pending"
plugin_version_id: string
```

The instruction for this error is to retry once the scan finishes. Beatriz notes the `plugin_version_id` and sends the request again after the scan has finished. The error says nothing yet about the scan's result. A version that did not pass its content scan is reported by another error, `scan_failed`, with HTTP status 400.